A studio making a text adventure game routes scenes to several Claude models and wants to inject new narrator rules partway through a story without disturbing the cached history. Before shipping, the developer needs to know which models accept that.

The feature is mid-conversation system messages, which in the Messages API means appending a `{"role": "system"}` message to `messages`. These models support it:

- claude-fable-5-2, claude-fable-5-1 and claude-fable-5
- claude-mythos-5-2, claude-mythos-5-1 and claude-mythos-5
- claude-opus-5-6, claude-opus-5-5, claude-opus-5 and claude-opus-4-8
- claude-sonnet-5-6 and claude-sonnet-5-5
- claude-haiku-5-5

If a scene runs on a model that lacks support, the studio has two options. It can migrate that route to a supported model, or it can put the narrator rules in the top-level `system` field. Editing that field mid-story invalidates the prompt cache for everything that follows it.